**There seem to be three ways to reach Claude on AWS. How do they compare for async tools?**

All three offer async tools on the Messages API (answering a slow tool call as running and sending the result later), but their model lists differ.

| AWS offering | Models listed |
| --- | --- |
| Amazon Bedrock | 10 |
| Claude Platform on AWS | 11 |
| Amazon Bedrock (bedrock-runtime) | 13 |

The longest list comes with limits: on bedrock-runtime, async tools work through InvokeModel only, not Converse, and are not available in AWS GovCloud. The lists also aren't nested. Claude Mythos 5 appears only on Amazon Bedrock's list among the three, Claude Platform on AWS lists no Mythos models, and Amazon Bedrock omits Claude Fable 5.2, Mythos 5.2, Opus 5.6 and Sonnet 5.6.